**Q: I thought vault `environment_variable` credentials had made hand-written credential tools obsolete in Claude Managed Agents. Any reason left to build one?**

There are four. The vault credential, which gives the agent's shell a placeholder and substitutes the real secret at egress, is the first thing to check for cloud environments. A host-side custom tool, where your own process makes the authenticated call, is the right pick when:

- the agent runs in a self-hosted sandbox, where env-var credentials are not yet supported;
- the client checks the credential's format locally and rejects the placeholder;
- the secret must never leave your infrastructure;
- the call needs binaries that live on the host.

If none of those describes your setup and you're on a cloud environment, use the vault credential.